# Pull request: add "Sign in with Claude" to the backup CLI

**Summary.** This change lets our Python command-line tool use signing in with Claude, which is in beta.

**Client type.** The tool is registered as a public client, the type that sends no client assertion. Of the client authentication parameters, it sends `client_id` and nothing else.

**Callback.** The tool listens on the local machine. Desktop and CLI apps of either client type may receive the callback on `localhost`, `127.0.0.1`, or `[::1]`. Because the port isn't known in advance, the registered redirect URI is `http://localhost:*/callback`, where the asterisk accepts any port. The request itself carries the real port.

```python
import secrets

def sign_in_params(client_id: str, port: int) -> dict:
    # Partial: the remaining authorization parameters are added elsewhere.
    return {
        "client_id": client_id,
        "redirect_uri": f"http://localhost:{port}/callback",
        "scope": "openid email",
        "nonce": secrets.token_urlsafe(32),
    }
```

**Parameters that differ for sign-in.**

- `scope` is required and holds one or more sign-in scopes. We include `openid` because no ID token is issued without it.
- `nonce` is recommended. It is a random value of at most 512 characters that `auth.claude.com` returns in the ID token. Since we send one, we have to check it, so the callback handler compares the two values.
- `request_uri` is absent, since it belongs only in a request that follows a pushed authorization request.

**Not in this change.** We use a standard authorization request, with the parameters in the query string. A public client can also use a pushed authorization request, which puts the parameters in a request body, so that option stays open without changing client type.